Rafael turned on full-text logging of Claude Cowork for the laptops at his logistics firm, yet some sessions still arrive with no prompt text. A dispatcher's phone sessions are bare, and so is a scheduled task that runs in the cloud each morning.

The gaps match the scope of `otlpContentCapture`, the device policy that adds content to Cowork's OpenTelemetry events on Team and Enterprise plans. It governs Cowork sessions started from Claude Desktop, whether they run on the user's computer or in the cloud. These sessions carry metadata only, whatever the policy says:

- scheduled tasks that run in the cloud
- chats that Claude moves into the cloud, where chat and Cowork are unified
- Cowork sessions started on the web or in the mobile app

For the dispatcher's work to include content, the session has to be started from Claude Desktop.